A memory store in Managed Agents is a persistent, filesystem-like store. An agent can read from it and write to it, and its contents carry across sessions. When the same store is attached to two sessions, those sessions have shared memory. Anthropic's "Agents that remember" workshop introduces it as the first fix for an agent whose sessions are otherwise isolated from each other.